Claude Cowork charts built from board decks and FRED data should be spot-checked before they go into a board deck. The check has two parts. First, open one of the original board decks and confirm that the revenue figures Claude extracted match what is on the slide. Second, verify that the FRED values, such as GDP growth and inflation, line up with the quarters requested in the prompt.